Every afternoon, a backend developer whose company uses Claude Platform on AWS finds that her AWS credentials have lapsed. She leaves Claude Code, renews them in another terminal window, and comes back to her session.

Claude Code has a way to do this from inside the session. Version 2.1.186 (June 22, 2026) added an option to the `/login` command labeled "Claude Platform on AWS - refresh credentials". The option is conditional: it appears when `awsAuthRefresh` is configured.

With `awsAuthRefresh` in place and Claude Code at 2.1.186 or later, she types:

```text
/login
```

and chooses "Claude Platform on AWS - refresh credentials". If the entry is missing from the list, she checks whether `awsAuthRefresh` is configured and runs `claude --version` to see whether her installation predates 2.1.186.